**I'd like a unit test that forces a truncated answer from Claude. What's an easy way to trigger one, and what do I assert on?**

Pair a tiny output limit with a prompt that needs a long reply. In the Python SDK, ten tokens for "Explain quantum physics" makes the Messages API cut the answer short, and `stop_reason` reports it:

```python
client = anthropic.Anthropic()
response = client.messages.create(
    model="claude-opus-5-6",
    max_tokens=10,
    messages=[{"role": "user", "content": "Explain quantum physics"}],
)

if response.stop_reason == "max_tokens":
    print("Response was cut off at token limit")
```

Assert on `response.stop_reason == "max_tokens"`. The call itself succeeds, so the truncation doesn't appear as an error. In production code, that branch is where you consider making another request to continue the response. If Resumable Messages (beta) are enabled on the request, use that feature's handling for `max_tokens` instead.